# Timeline: the life of a sandbox in the `openshell/` quickstart

The `openshell/` demo in anthropics/claude-quickstarts gives each Managed Agents session its own NVIDIA OpenShell sandbox, created, stopped and restarted by the host script `on-work.sh`. A worker inside it runs the agent's tool calls.

**Creation.** OpenShell allows names of up to 19 characters from `[a-z0-9-]`. The script uses `shs-` followed by the session ID's last 15 characters and stores the full ID in the `session` label. Lengthening the prefix means shortening the ID portion; otherwise `sandbox create` fails with `name exceeds maximum length (N > 19)`.

**About 10s after each start.** OpenShell loads the policy once, and every policy load closes the sandbox's open connections. The worker logs `stream disconnected; reconnecting`, reopens its event stream and picks up any tool call it missed. The same thing happens right after `openshell policy update`, and both cases are expected.

**About 60s after the agent's last turn.** From this point the sandbox is stopped. Running `openshell policy update ... --wait` now prints `Timeout waiting for policy version N to load` and exits 124. The update is still saved and loads at the next start, so `--wait` belongs only when a worker is up.

**If the main process dies.** The main process is `sleep infinity`, and the likeliest killer is the agent, which runs as the same user. The sandbox goes to `Error`, a state OpenShell can neither start nor stop, so the script deletes it together with `/workspace`. The session's next message gets a fresh sandbox with an empty `/workspace`. A create that fails after the gateway accepted it, such as an unpullable image, also ends in `Error`, but that session is stuck: fix the image and create a new session.

**Afterward.** Stopped sandboxes accumulate by design, since stopping preserves `/workspace` for the next message and nothing removes them later. When no session is live, this clears them all, running ones and decision logs included:

```
openshell sandbox delete $(openshell sandbox list --selector app=shs-openshell --names)
```